**Cloud DNS startup checks for `closed` and `gateway` sandboxes**

Among the startup checks of self-hosted Claude Managed Agents on Kubernetes are tests of cloud providers' DNS on TCP port 53. They run when `egress.mode` is `closed` or `gateway`, and a connection that succeeds prevents the sandbox from starting.

| Provider's DNS | Address |
| --- | --- |
| Google Cloud | `169.254.169.254` |
| Amazon VPC | `169.254.169.253`, `fd00:ec2::253` |
| Azure | `168.63.129.16` |

When the path is open because of a network policy or host firewall rule that you added, exclude the sandboxes from that rule.